**`BETA_TRACING_ENDPOINT` in Claude Code**

`BETA_TRACING_ENDPOINT` is the destination that Claude Code uses for two OpenTelemetry signals, logs and traces, while detailed beta tracing is active. In that mode, Claude Code exports both signals to this endpoint rather than through the logs and traces exporters. The feature is in beta. On v2.1.251 or later, a value that a developer set is removed when a managed setting, meaning one that an administrator applies to all users, decides where logs or traces go.